A department head has a ticket board where some requests, such as a research write-up or a slide deck, sit untouched because nobody has a free afternoon. He wants to know how such tickets could be routed to an agent.

Brainlabs built a task agent called Get Stuff Done that works tickets on a Kanban-style board in Notion. Anthropic's case study lays out the handoff. A Notion agent tags a task with "Claude" when it judges the work complex enough. The managed agent, running through Managed Agents inside Notion, picks it up from there. It draws on the media agency's skills library and on connectors to Slack, Google Calendar and other platforms, and produces outputs like PowerPoints and research documents. The Brainlabs team put the agent to work on its own projects, including managing the Claude Cowork rollout itself.